"Why did the reasoning in my recent turns stop counting?" asks an engineer whose circuit-design helper summarizes old messages and keeps the latest ones word for word.

The helper uses on-demand compaction on the Claude API (beta `compact-2026-09-04`), where a `compaction` block replaces the summarized messages. The `thinking` blocks in the kept turns verify only if all three of these hold:

1. The model serving the request can read that thinking.
2. Each compaction request sent since the thinking was produced ran on a model with preserved thinking, the feature that checks replayed thinking against the conversation before it.
3. `system` and `tools` are still what the compaction request carried.

The third condition has a single exception: a tool marked `defer_loading: true` that nothing has referenced. The engineer should test each condition separately, because the API accepting the block does not show that the kept thinking verified.